**Q: Our users join Zoom web meetings on Chromebooks and Surface tablets. I'm guessing those count as desktop for feature support, not mobile?**

Your guess is right. For the Zoom Meeting SDK for Web, Chromebooks have the same support as desktop Chrome, and a Microsoft Surface has the same support as Windows desktop browsers.

Other tablets line up with their mobile platforms instead. An iPad gets the same support as iOS Safari, and an Android tablet gets the same support as Android browsers. This device mapping comes from the browser support reference in the Zoom plugin, a partner-built Claude plugin for planning, building and debugging Zoom integrations.